**What `memory_sync_deletions` does and does not govern**

`memory_sync_deletions` is an option of the Python `EnvironmentWorker`, the SDK worker that executes tools for self-hosted Claude Managed Agents (beta). TypeScript spells it `memorySyncDeletions` and Go `MemorySyncDeletions`. Its reach is narrow: it decides whether a file removed inside the sandbox is also deleted from the attached memory store. The accepted values are `"enabled"`, `"log_only"` and `"disabled"`. Under each of them the worker uploads changed files and downloads remote changes in exactly the same way.

```python
EnvironmentWorker(client, environment_id=environment_id, environment_key=environment_key,
                  workdir="/workspace", memory_sync_deletions="disabled")
```